`rbac_role_created` and `rbac_role_deleted` are two activity types in the Claude Compliance API feed, `GET /v1/compliance/activities`. The first records that an admin created an RBAC (role-based access control) custom role, and it includes `role_id`, the tagged ID of the created role, together with `role_name`. The second records that an admin deleted an RBAC custom role. It includes `role_id`, the tagged ID of the deleted role, and has no `role_name` field.